"Our prompt was never that long," says the engineer of a brewery recipe-scaling agent, looking at 1,760 input tokens in a response where the largest single entry shows 1,348.

The agent uses the beta advisor tool (header `advisor-tool-2026-03-01`), in which an executor model consults an advisor model partway through. Each top-level `usage` field, including `input_tokens`, `output_tokens` and `cache_read_input_tokens`, adds up that field over every executor iteration. Later iterations re-send the growing conversation along with earlier output, so the input sum is bigger than any one prompt.

| Iteration | Input | Output |
| --- | --- | --- |
| Executor | 412 | 89 |
| Advisor | 823 | 1,612 |
| Executor | 1,348 | 442 |
| Top level | 1,760 | 531 |

The top row values come from 412 + 1,348 and 89 + 442. The advisor's 823 and 1,612 show up only in `usage.iterations`.